Claude Home Screen widgets are custom phone widgets that a user can ask Claude to build for an iPhone, iPad, or Android Home Screen. Anthropic announced them on December 14, 2026, in an article titled "Make your own phone widgets with Claude." The feature launched in beta and was offered on the Pro, Max, and Ultra plans. Getting started requires updating the Claude app.